In a hurry before a launch, a developer of a recipe-nutrition labeling service wants to attach a grocery brand's bucket today and record which customer it belongs to next week, once someone finds the ID.

That order doesn't work with Enterprise Frontier Safeguards (EFS) on Claude Platform. The customer's user profile, the Anthropic-approved profile from onboarding that customer, has to be set at the moment the bucket is connected. It can't be added afterward. A bucket connected without it can end up holding other customers' data, so the grocery brand's bucket could receive data from the service's other clients.

The developer should find the profile first. In the Claude Console, that means selecting **Use this storage destination exclusively for one of your customers** and the brand's user profile. With the Admin API, it means sending `user_profile_id` in the `POST /v1/organizations/external_storage` request.